An open-source maintainer named Diego reads his agent's transcripts in a tool he wrote with the TypeScript Agent SDK. Now and then a turn contains a contributor's words from a pull request, and he wants those turns styled as outside news.

In Claude Code v2.1.330 or later, a message whose `origin` has `kind: "task-notification"` can carry `subkind: "external-event"`. A task notification is a turn injected without a fresh user prompt, and this subkind means that it reports an event outside the session and can quote a third party.

```typescript
function isExternalEvent(origin: SDKMessageOrigin) {
  return origin.kind === "task-notification" && origin.subkind === "external-event";
}
```

The check won't catch every pull request update. PR activity can arrive either with `external-event` or with no `subkind` at all, so Diego can't conclude from a missing value that a notification is unrelated to a PR.